**Why a self-hosted Agent Proxy can still run its old version after an update**

A proxy that keeps its previous version after new software has been installed has probably not been restarted: the self-hosted Agent Proxy switches versions only on restart. The version it switches to is decided by its Claude Code. Every Claude Code release is tied to one proxy version and its SHA-256, fetches that version if it isn't present, and rejects any copy with a mismatched hash. An operator who wants a newer proxy therefore updates the proxy's Claude Code and then restarts the proxy.